An architecture studio's assistant launches long energy-model runs on building designs, and a developer is reviewing which of its history-cleanup routines are risky. The runs are async tools on the Claude API, meaning slow calls answered at once with `status: "running"`, and the conversation uses preserved thinking, which applies a prefix check.

Running results and late results pass that check. These edits can fail it:

- Adding the wait tool entry, or editing it.
- Editing a result that comes before a response containing a thinking block.
- After a compaction summary, dropping or editing a call that was still running at that point, or that call's latest result before it.

The list gives examples and is not complete, so a cleanup routine that makes some other edit is not automatically safe. The outcome of a failed prefix check depends on the model the studio uses.